# Troubleshooting: a plugin from my local Claude Code marketplace does not appear

**Symptom.** You built a Claude Code plugin marketplace (a directory with `.claude-plugin/marketplace.json`) named `my-marketplace`, listed `my-first-plugin` in it, and the plugin is not available. Work through these checks in order, running each command in your shell.

**Is the plugin itself valid?**

```bash
claude plugin validate ./my-marketplace/plugins/my-first-plugin
```

A last line of `✔ Validation passed` clears the plugin in its copied location, which moves suspicion to the marketplace.

**Is the marketplace file valid?**

```bash
claude plugin validate ./my-marketplace
```

Given the marketplace directory, the command checks JSON syntax, required fields, and each plugin entry, and it finishes with the same `✔ Validation passed` line. One fault gets through: a `source` path to a directory that doesn't exist passes validation and fails at install with `Source path does not exist: <path>`.

**Was the marketplace registered?**

```bash
claude plugin marketplace add ./my-marketplace
```

The terminal confirmation is `✔ Added marketplace: my-marketplace (declared in user settings)`, which shows that your user settings file now records it.

**Was the plugin installed under the right id?** The install id joins the entry's `name` and the marketplace's `name` with `@`.

```bash
claude plugin install my-first-plugin@my-marketplace
```

Expect `✔ Installed plugin: my-first-plugin@my-marketplace (scope: user)` in a terminal.

**Did it load?**

```bash
claude plugin list
claude plugin details my-first-plugin
```

The first command should show `my-first-plugin@my-marketplace` with `Status: ✔ enabled`. The second prints a `Component inventory` section of what the plugin loaded; for a plugin whose only skill is `hello`, it reads `Skills (1)  hello`.